**Q: So what happens if I ask for an on-brand email with the Brand Voice plugin but there are no brand guidelines anywhere for it to find?**

The brand-voice-enforcement skill in Tribe AI's Brand Voice plugin has Claude say "I couldn't find your brand guidelines" and lay out three ways forward. You can run `/brand-voice:discover-brand` to find brand materials across your platforms. You can run `/brand-voice:generate-guidelines` to create guidelines from documents or transcripts. Or you can paste guidelines directly into the chat or point to a file. The skill then tells Claude to wait until you provide guidelines before proceeding with the content.